**Running the Ruby MCP client without a key or without a path**

Start the Ruby MCP (Model Context Protocol) tutorial client with no API key and it still connects to the server, then stops with a hint to set one. Omit the server path and it prints "Usage: ruby client.rb <path_to_server_script>", exiting with status 1. The order comes from the main script, which passes `ARGV[0]` to `connect_to_server` before checking `ANTHROPIC_API_KEY`.

```ruby
client.connect_to_server(ARGV[0])

api_key = ENV["ANTHROPIC_API_KEY"]
if api_key.nil? || api_key.empty?
  puts <<~MESSAGE
    No ANTHROPIC_API_KEY found. To query these tools with Claude, set your API key:
      export ANTHROPIC_API_KEY=your-api-key-here
  MESSAGE
  exit
end
```